**When federation settings are overridden by an environment variable**

Workload Identity Federation settings for the Claude API lose out to an access token set in one particular environment variable. This can come up after you export a token to try a cURL call, such as creating a session in the Claude Managed Agents beta. The variable is `ANTHROPIC_AUTH_TOKEN`. Confine it to the single shell that runs the cURL command, so that it doesn't override federation elsewhere.